**Am I right that the citation skill in AI Visibility - Automations.app treats "cited" and "actually backs up the claim" as different things?**

Yes. The skill is called ai-visibility-citation-map, and it belongs to the AI Visibility - Automations.app plugin in the Claude marketplace on claude.com. The plugin's listing says that it analyzes visible citations and linked source domains, and that it keeps three things apart while doing so: attribution, mention and actual support. Attribution and mention are therefore each treated separately from actual support. The material that the skill examines, by the listing's description, is the citations that are visible and the domains of the sources that are linked.